**Q: We're building a product with lots of customers. Does each one need their own agent so memories stay separate?**

One agent configuration is enough. In Claude Managed Agents (beta), memory stores, the document collections that persist across sessions, are attached per session. You can create a store for each end user, team, or project while every session shares the same agent.

Two other patterns commonly lead to multiple stores. The first is shared reference material: a single read-only store of standards, conventions, or domain knowledge is attached to many sessions and kept apart from each session's own read-write store. The second is differing lifecycles, where a store outlives any single session or gets archived on its own schedule. A session supports up to 8 stores.